**Placing an invited user in RBAC groups on acceptance**

A Claude Enterprise organization that has RBAC groups can name, at invitation time, the groups that a new user should be assigned to. The assignment takes effect once the person accepts the invite. Up to 100 group IDs fit in one request, and the calling key needs the `write:rbac_groups` scope. Other organizations cannot send a non-empty list. The IDs are passed in `rbac_group_ids`, an optional array on the Create Invite endpoint of the Claude API (`POST /v1/organizations/invites`).